"Is this something custom, or a pattern we already know?" asks the tech lead of a video-captioning service while reviewing a proposal to let studios pay for Claude usage from their own accounts.

It is a known pattern. The proposal uses Linked billing, part of Claude Platform OAuth, and the flow that links a customer's Claude organization to the product's OAuth app is the OAuth authorization code flow with PKCE. The back end redirects the browser to the approval page on `auth.claude.com`. A studio user with the Admin or Billing role approves, the browser returns with a one-time code, and the back end exchanges the code for the connection's ID and OAuth tokens.

The lead notes one risk: Claude Platform OAuth is a beta, so endpoints, parameters, and behavior can change, and it might not be suitable for production use.